Every top-level directory must be either scanned or explicitly skipped when the Claude Security plugin scans a whole repository; its workflow demands this of the inventory. The check can end four ways. The tree may be fully accounted for (`"checked"`), some directories may fall in neither group and be listed in `coverage.unaccountedTopLevelDirs` (`"partial"`), or completeness may be impossible to check (`"not-checkable"`). Diff, commit and scoped scans, and low-effort runs without an inventory, get `"not-applicable"`. The result is stored in `coverage.completenessCheckOutcome`.